Omar is designing a bot that joins sales calls on Zoom all day. He has several kinds of credentials available and must decide which to try first, and he also wants to avoid a join attempt made with a stale one.

The resilient bot checklist for the Meeting SDK on Linux, part of the partner-built Zoom plugin in anthropics/knowledge-work-plugins, has an item for each concern.

On order, it says to handle authentication fallbacks as OBF → ZAK → password. The bot tries the OBF token first, moves to the ZAK token next, and uses the meeting password last. OBF and ZAK are two token types that a bot can supply when joining.

On staleness, it says to keep authentication tokens fresh by regenerating them before they expire.